**`fullUrl` with `urn:uuid:` in a FHIR transaction**

`fullUrl` can give a new resource in a FHIR transaction Bundle a temporary address of the form `urn:uuid:...`. Another entry in the same bundle can then reference the resource by that value. The `fhir-developer` skill in Anthropic's Claude for Healthcare plugin shows this with a Patient entry and an Observation entry created in one transaction, where the Observation's `subject` repeats the Patient's `fullUrl`.

Patient entry:

```json
"fullUrl": "urn:uuid:patient-1"
```

Observation resource:

```json
"subject": {"reference": "urn:uuid:patient-1"}
```